A market-analysis product has a "deep dive" switch. While it is on, the assistant may launch costly multiagent workflows without asking each time, and that freedom must end when the analyst turns it off.

Mid-conversation system messages on the Claude Messages API handle this kind of session-level mode. They are `role: "system"` entries appended to `messages`, supported on models such as `claude-opus-5-6`. When the switch is enabled, the app appends a message granting standing consent to the expensive capability. Every several turns it adds a short refresher. When the mode is disabled, it sends an exit notice:

```json
{"role": "system", "content": "Deep dive mode is off. Ask before launching multiagent workflows."}
```

All three messages carry operator-level priority. None of them edits the top-level `system` field, so the cached history ahead of each one still matches.